**`get_session_messages()` (Claude Agent SDK, Python)**

`get_session_messages()` loads a stored conversation for display without spawning the agent. It is a pure file read that reconstructs the message chain from the transcript and returns user and assistant turns in order. Each `SessionMessage` has a `type`, a `uuid` and a `message` dict. The function needs `claude-agent-sdk` v0.1.51 or newer.

```python
from claude_agent_sdk import get_session_messages

messages = get_session_messages(session_id, directory=DEMO_DIR)
for m in messages:
    print(m.type, m.uuid)
```

`session_id` identifies the stored session, and `DEMO_DIR` is the project directory where it was created.